**Keep-tail compaction on the client**

Keep-tail compaction summarizes older history while replaying a tail of recent turns verbatim. When a client does this itself on a Claude model with preserved thinking, such as Claude Fable 5.2 or Claude Haiku 5.5, it should strip the `thinking` and `redacted_thinking` blocks from the retained turns. Text and tool calls stay. Preserved thinking ties each block to the messages before it, and the summary has replaced those messages. A rolling keep-last-N scheme loses the tail's thinking in this way at every compaction.